The choose-zoom-approach skill in the partner-built Zoom plugin for Claude opens with one guiding principle: "Pick the smallest correct Zoom surface for the job, then layer in only the supporting pieces that are actually required." A surface here is one of Zoom's integration options, such as the REST API, the Meeting SDK or Zoom MCP. The primary surface is chosen first, and further components are added only when the job requires them.